**Claude has started replying in a Slack channel that has guests in it, right after we ran Terraform. We had blocked that. What happened?**

Check whether `guest_policy` is in the `settings` of your Claude Tag channel or workspace resource. It is one of the settings that Terraform clears when the configuration leaves it out. If the stored policy was `restrict`, clearing it can let Claude answer while a Slack guest is in the channel.

To fix it, declare `guest_policy` in the resource. Don't copy the shape from an API request, though: the setting is an object in the Claude Tag API and has a different form in Terraform. The `anthropics/anthropic` provider pages on the Terraform Registry list the arguments to use. The Claude Tag API is in beta and available only to Claude Enterprise organizations.